The ncr-writeup skill of Anthropic's Claude for Manufacturing plugin describes having two revisions of a print in circulation as a genuine root cause, and as one of the most common in the industry. Its example has a shop copy at Rev A while the library holds Rev C. In that situation, the skill says, the mismatch is not a nuisance to clear up quietly: it is probably the finding itself, and it belongs in the nonconformance report (NCR).